To have a Claude API request that carries a structured outputs schema move from a Claude 5.5 or earlier model (Claude Mythos Preview included) to a later one, a developer has to spell out the later model by name. Without that explicit naming, the move doesn't happen. The name goes either in `model` or in a `fallbacks` entry, which belongs to server-side fallback.